**Our team routes Claude Code through an LLM gateway. Auto mode stops again and again with "the server returned no safety verdict". Could the gateway be involved?**

It could, and it's the thing to inspect when the stop keeps coming back. Claude Code's auto mode can halt a turn with `Auto mode is unavailable — the server returned no safety verdict for the last 10 responses` after repeated responses without a verdict from server-side classifier review. If that repeats and your requests travel through an LLM gateway or proxy, look for two behaviors: cutting streaming responses short, and rewriting them. Claude Code's gateway compatibility guide lists what a gateway has to pass through unchanged, and its material on server-side classifier review describes which gateway behavior leads to denials.